The `morning-plant-pulse` skill in Claude for Manufacturing tells Claude to lead the reply and the page, on every run, with the `safety:` lines its compute engine prints, word for word without the prefix, even when a check fails. Claude adds a same-form line for a machine seen seized, down or under repair only through a CMMS (maintenance system) connector. If the engine printed none, Claude names each machine whose records say so and writes: "Follow your plant's lockout procedure before anyone works on a machine. This is not a safety assessment, and a machine this report does not name is not cleared."